`navigate` is the member method that handles navigation in a custom driver for Claude's browser use tool, built on the beta toolset class in the Python or TypeScript SDK. It receives a `BetaBrowserNavigateInput`, which has `url` and `tab_id`. It returns a `BetaBrowserNavigateResult` with three values: `url`, `status`, and `title`. In this Python version, `self.backend` is your own wrapper around an automation library such as Playwright.

```python
def navigate(
    self, context: BetaToolsetCallContext, input: BetaBrowserNavigateInput
) -> BetaBrowserNavigateResult:
    page = self.backend.goto(input.url, input.tab_id)
    return BetaBrowserNavigateResult(
        url=page.url, status=page.status, title=page.title
    )
```